A company newsletter is one of the use cases that Claude Academy describes for Claude. With access to a company's channels, Claude reads across them, works out which developments matter to the person asking, and packages those developments as a publication-style digest. The result is curated company intelligence in a format meant to be read. Catching up across channels and platforms by hand can take hours, while the digest takes minutes of reading.